Sixty attempts at 5-second intervals is the limit on how long Claude keeps checking whether a Tres Finance presync export is finished. Each check looks up the most recently created report whose name contains the export name and reads back its `id`, `status`, `progress` and `link`:

```graphql
query {
  report(name_Icontains: "<exportName>", limit: 1, ordering: "-createdAt") {
    results { id status progress link }
  }
}
```

A status of `DONE` is the signal to download the `link` URL with `curl` into `data/<org_name>/presync.xlsx`. The TRES Finance plugin's `tres-erp-rule-suggestions` skill sets out this polling routine in Step 1.5.